**Turning on command sandboxing from TypeScript Agent SDK code**

An agent built with the TypeScript Agent SDK does not get sandboxed command execution by default, because the switch for it starts at `false`. To sandbox commands and set network restrictions in code, give `query()` a `sandbox` option and set `enabled: true` inside it:

```typescript
options: {
  sandbox: { enabled: true }
}
```

The object under `sandbox` holds the remaining sandbox controls as well, including the network configuration. In the typings of `@anthropic-ai/claude-agent-sdk`, the type of that object is `SandboxSettings`.